While sketching a config file for a library-catalog chatbot, a developer wants to register the alert address now with an empty subscription list, pick an ID by hand, and choose event types later.

Organization webhooks, in beta on the Claude API and managed under `/v1/organizations/webhooks`, divide the fields differently. `enabled_events` is an array of strings naming the event types that the endpoint receives, and a create request must list at least one. `name` and `description` are optional strings for the developer's own use. Anthropic sets `id`, which starts with `wep_`, along with `created_at` and `updated_at`.

So the config supplies values like these and records the `wep_` ID that Anthropic assigns:

```json
{
  "url": "https://example.com/anthropic-webhooks",
  "name": "Bucket alerts",
  "enabled_events": ["external_storage.failed", "external_storage.recovered"]
}
```

A later update to the endpoint can change the event list.